Mei designs the interface for a coaching company's desktop app and has mockups ready for a fully branded meeting screen. Her engineer has not yet managed to get a Zoom call to connect reliably, and they are debating which job comes first.

The Zoom plugin's Meeting SDK Electron preflight runbook, published in Anthropic's knowledge-work-plugins repository, sets an order: "Choose default/full UI first, then move to custom UI after stable join/start." In other words, the Electron app should begin with the default, full interface, and custom UI work waits until joining and starting meetings is stable.

For Mei's team this means the engineer wires up the Zoom Meeting SDK with the default UI and confirms that both join and start behave dependably. Her branded screens come in as the next step, once that condition is met.